When the `dialogExpiry` deadline (five minutes by default) passes on Claude Code's mid-session Fable usage-credits prompt, Claude Code ends the turn without sending the request and keeps your model. The prompt, which asks for consent to continue on a Fable model using usage credits, returns with your next message on Fable. Sending a message while the prompt is open can end the turn the same way. The deadline applies in sessions with Remote Control connected, split-pane teammate sessions, background sessions, and Agent SDK applications such as VS Code.